**Renewal data a person will probably have to supply**

Three entries in a SaaS renewal record often depend on a human: `clm_id`, `annual_value` and `business_owner`. For these, and for any other renewal-tracker field that neither the contract nor the context settles, Claude is instructed to leave the field out and report that it is missing so someone can fill it in. This rule for gaps in the handoff record is set by saas-msa-review, the SaaS review skill in the commercial-legal plugin of Anthropic's claude-for-legal repository.